`client.messages.stream(...)` and `client.messages.create({ ..., stream: true })` both stream a Claude API response in the Anthropic TypeScript SDK, with a trade-off between them. The first supplies event handlers and accumulates a final message. The second returns nothing more than an async iterable of the stream's events, builds no final message object and so uses less memory.

```typescript
const client = new Anthropic();

const stream = await client.messages.create({
  max_tokens: 1024,
  messages: [{ role: "user", content: "Hello, Claude" }],
  model: "claude-opus-5-6",
  stream: true
});
for await (const messageStreamEvent of stream) {
  console.log(messageStreamEvent.type);
}
```